Halfway through a large migration, Ravi notices that his Claude Code conversation is crowded with search results and side investigations. He has been opening fresh sessions and re-explaining the project just to get a tidy conversation back.

Subagents address this. They are separate agents that take on individual tasks, and offloading work to them keeps the main agent's context window, the material it is currently working from, clean and focused. Ravi can hand each side investigation to a subagent and keep the main conversation on the migration plan.

The same feature helps when a problem deserves more effort. Appending "use subagents" to any request makes Claude throw more compute at it. For the hardest part of the migration, Ravi writes:

```
> find every place that still depends on the old billing module. use subagents
```